Each chapter of an interactive-fiction studio's game has its own `dialogue.txt`. The developer copies files into one folder before Claude revises them, and the copies keep overwriting each other because they share a name.

The studio runs Claude Platform's text editor tool (`str_replace_based_edit_tool`, type `text_editor_20250728` for Claude 4 and later models) with `claude-opus-5-6`, and its Python handler makes the edits. This helper, called before each edit, gives every copy a unique name:

```python
import os
import shutil
import uuid

def backup_file(file_path, backup_dir):
    """Create a backup of a file before editing."""
    # Keep backup_dir outside the directories that Claude can edit
    backup_name = f"{uuid.uuid4()}-{os.path.basename(file_path)}"
    if os.path.exists(file_path):
        return shutil.copy(file_path, os.path.join(backup_dir, backup_name))
    return None
```

The UUID prefix separates the copies, and the base name shows which filename each came from. `shutil.copy` places the copy in `backup_dir`, which stays outside anything Claude can edit. For a file that doesn't exist, the helper returns `None`.